Daniel's internal catalog shows the reusable capabilities his team has uploaded for Claude. He had written three near-identical conversion functions in Go, one each for the results of creating, fetching and listing, because every call returned a differently named type.

Version 1.68.0 (2026-08-27) of the Anthropic Go SDK removed the reason for that duplication in the beta Skills service. `BetaSkill` became the name of the Skill object returned by `client.Beta.Skills.New()`, `Get()` and `List()`:

```text
BetaSkillNewResponse, BetaSkillGetResponse, BetaSkillListResponse -> BetaSkill
BetaSkillVersion*Response -> BetaSkillVersion / BetaDeletedSkillVersion
```

One function that takes `BetaSkill` can replace his three. Skill versions are handled with `BetaSkillVersion`, and `BetaDeletedSkillVersion` is the deleted counterpart. Daniel should check older uses of the name `BetaSkill`: before 1.68.0 it meant the container skill reference in beta Messages, which the same release renamed `BetaContainerSkill`.